The design team at a software firm keeps finding off-brand charts in board decks. Finance makes them with Claude, and nobody in Finance has read the style guide.

Claude admins can provision a skill, a set of instructions for a specific task, for every user in the organization. The design team releases a branding skill, an admin provisions it for everyone, and charts that Finance creates afterwards follow the company's branding guidelines.

The same approach serves other workflows that cut across departments. Performance review skills help managers draft self-reviews or compile peer feedback. A company wiki can be built by connecting Claude to the organization's knowledge base and pairing that connection with skills that know how to search it and synthesize what they find.